`client.messages.stream()` is the streaming helper of the Claude API Python SDK, and it accumulates state while events come in. It assembles three things on the caller's behalf: the response text, the inputs of tool calls, and usage. Read them from the message that `get_final_message()` returns instead of gathering them from individual events.

```python
with client.messages.stream(
    model="claude-opus-5-6",
    max_tokens=64000,
    messages=[{"role": "user", "content": "Hello"}]
) as stream:
    for text in stream.text_stream:
        print(text, end="", flush=True)
    final_message = stream.get_final_message()

print(final_message.content)
print(final_message.usage.output_tokens)
```